**Q: Sentence stems and the glossary only go on the struggling group's worksheet, don't they? I'm asking about social studies in k12-lesson-differentiation.**

They go on all three. Rule R8 of the social studies reference in Anthropic's `k12-lesson-differentiation` skill lists defaults that Claude applies silently when the teacher has not specified otherwise. Under what it calls UDL features, sentence stems and a vocabulary glossary appear in all three student worksheets, and the rule states outright that they are not for the Below tier only. The other silent defaults set the number of levels at 3, name the tiers below / at / above, and make the scope the full lesson, which means all phases plus the exit ticket.